The customer-research skill in Anthropic's customer-support plugin has Claude compile its results into a structured research brief. The template starts with Answer, a clear and direct response that leads with the bottom line, and a Confidence rating with an explanation of what drives it:

```
**Confidence:** [High / Medium / Low]
[Explain what drives the confidence level]
```

After those come Key Findings grouped by where they were found, Context & Nuance, Sources with what each one contributed, Gaps & Unknowns, and Recommended Next Steps.